`chatsAndSessions` is an optional field of a usage tag (beta) in the `usageTags` setting of Claude Desktop on 3P. It decides whether users can add the tag to chats, sessions, and scheduled tasks that aren't in a project. The field accepts `off`, `optional`, or `required`, and `off` is the default. Claude Desktop versions before 19.28495.1 ignore it.

```json
{"name": "team", "values": ["Audit", "Tax"], "chatsAndSessions": "optional"}
```